The Claude Partner Network reseller program adds a way to buy Claude without removing the existing ones. Businesses can still buy Claude directly from Anthropic, or through Amazon Bedrock, Google Cloud and Microsoft Foundry. Anthropic says that expanding the network offers more choice for businesses and partners, and that for partners, reselling adds another way to serve their customers.